**Can a script get an answer out of Claude Code with no UI, and even pick up an earlier session?**

Yes. Add `-p`, which sends text as a prompt and prints the reply without the interactive interface. Give the prompt as an argument or on stdin:

```bash
claude -p "your question"
echo "your question" | claude -p
```

The flag also works together with `--continue` and with `--resume <session-id>`. This Windows example feeds a file in as the prompt:

```text
type notes.md | claude -p --continue
```

Leaving out `-p` starts an interactive session instead. On Windows, doing that with piped input ends in `Claude Code can't read the keyboard here` and exit code 1.